`ServiceAccount` is the object returned by the Claude API's Create Service Account endpoint (`POST /v1/organizations/service_accounts`). It describes a named non-human identity within the caller's organization and has eleven fields:

- `type`, with the value `"service_account"`
- `id`, `name`, `description` and `organization_role`
- the timestamps `created_at`, `updated_at` and `archived_at`
- the actor references `created_by_actor_id`, `updated_by_actor_id` and `archived_by_actor_id`